**Returning the screen image and pointer location to Claude in Python**

Coordinates that Claude sends to a desktop driver refer to pixels in the image the driver captured. With the beta computer toolset in the Python SDK, `screenshot` delivers that image as `BetaScreenshotResult(data=data, media_type="image/png")`, where `data` is a base64 PNG. The pointer's location goes back from `cursor_position` as `BetaComputerCursorPositionResult(x=x, y=y)`. Tool methods share the signature `(self, context: BetaToolsetCallContext, input: ...)`, and `anthropic.types.beta` provides input types such as `BetaComputerScreenshotInput`.

```python
from anthropic.tools.computer import (
    BetaComputerCursorPositionResult,
    BetaScreenshotResult,
    BetaToolsetCallContext,
)
from anthropic.types.beta import (
    BetaComputerCursorPositionInput,
    BetaComputerScreenshotInput,
)
```